Pasting a whole Markdown file between shell quotes is how a firmware developer for a smart-thermostat maker first tried to measure `CLAUDE.md` from the terminal. Apostrophes and line breaks in the file kept breaking the command.

The `ant` command-line tool avoids the pasting. With `ant messages count-tokens`, which reports Claude token counts, the message content can refer to a file by its path with an `@` in front:

```sh
ant messages count-tokens --model claude-opus-5-6 \
  --message '{role: user, content: "@./CLAUDE.md"}' \
  --transform input_tokens -r
```

Here `"@./CLAUDE.md"` stands for the file to be counted, sent as a user message. Adding `--transform input_tokens -r` selects the `input_tokens` value, the figure the developer is after. The `--model` option should hold the ID of the model that will do inference, `claude-opus-5-6` in this example, since each count applies to a specific model.